**If one of our Claude API keys leaks, can we stop it from working outside our own network?**

Use IP allowlisting, a beta feature for organizations that use Claude. You name the IP ranges that you trust, and Anthropic then accepts covered requests (requests to the endpoints and apps that the feature applies to) only when they come from those ranges. An attacker who finds your API key but calls from somewhere else has a much harder time doing anything with it. That can prevent data leaks, and it lowers the likelihood that your organization gets charged for abusive use of the stolen key.